**I haven't settled on a model, prompt or tools yet, so coding feels premature. Where can I just tinker with an agent's setup?**

Open the visual agent builder in the Claude Console at https://platform.claude.com/workspaces/default/agents/create/. It is an interface for creating and configuring Claude Managed Agents agents, and its purpose matches your situation: you iterate on the configuration interactively and write code afterward. The builder walks you through each field of an agent definition, so you can swap the model, revise the system prompt or change the tools until you are satisfied. Keep in mind that the Console agent builder is in beta, and that status holds on every model you can pick.